**Unlisted designs, slide decks, or missing optional plugins after an early migration**

If a Claude Desktop device migrated to the Enterprise Admin Console early and its user's designs and slide decks don't appear, the files remain on the device and are simply unlisted. Optional organization plugins can be missing too, when they come from a marketplace offered at the same repository or URL as before. With the **Automatically import earlier third-party sessions** switch on, a device that migrated before the relevant release receives the items when it first starts that release or a newer one. The plugins came with release 2.42304.0, and the designs and slide decks came with release 7.37095.0.